**Embedding Zoom's Web SDKs: Placement and Header Requirements**

Anthropic's knowledge-work-plugins repository on GitHub contains a partner-built Claude plugin for planning, building and debugging Zoom integrations. One of its use-case guides, "Web SDK Embedding", explains how to place the Zoom Meeting SDK or the Zoom Video SDK inside an iframe. It deals with iframe setup, CORS headers and cross-origin requirements, and it names two of the plugin's skills as needed for the job: zoom-meeting-sdk (Web) and zoom-video-sdk (Web).

The guide distinguishes three placements. In the same-origin option, the SDK is loaded in the main page. In the same-origin iframe option, the SDK runs inside an iframe on the same domain. In the cross-origin iframe option, the SDK runs inside an iframe on a different domain.

Cross-origin embedding brings a header requirement when the page uses SharedArrayBuffer. According to the guide, cross-origin embedding with SharedArrayBuffer needs two HTTP response headers, Cross-Origin-Opener-Policy (COOP) and Cross-Origin-Embedder-Policy (COEP), with these values:

```
Cross-Origin-Opener-Policy: same-origin
Cross-Origin-Embedder-Policy: require-corp
```

SharedArrayBuffer matters because of the features that depend on it. The guide lists three: 720p sending, virtual backgrounds and gallery view. A developer who embeds a Zoom SDK across origins and wants any of those three features therefore needs SharedArrayBuffer, and with it both the COOP header set to `same-origin` and the COEP header set to `require-corp`.